An integrations developer wants proof that her Claude Code plugin sent the right project key to a fake ticketing server. Her check keeps reading Claude's closing message, which never mentions the key.

Graders in `claude plugin eval` (Claude Code v2.1.269 or later) can be pointed elsewhere. A `regex` grader takes a `target` and an `llm` grader takes a `focus`, and both accept the same values:

- `last_message`: Claude's final response text, the default
- `trace`: the session as JSON
- `files`: the paths Claude created
- `{ source: file, path: <path> }`: one workspace file's contents
- `mock_calls`: each call Claude made to a mocked MCP tool, with its input and the mock's answer

A mocked tool is a stand-in defined under `mocks/`, so `mock_calls` fits her case:

```markdown
---
type: regex
pattern: PROJ-OPS
target: mock_calls
---
```